To gather unfinished work, a user might tell Claude, "List all open tasks from this week's notes and add to my to-do list." To file a conversation, the request could be "Create a note from this chat and add it to our GTM collection." For checking an idea, there is "Search my notes for pricing strategy and validate our thinking with research." All three are the sample prompts given on the Claude Marketplace listing for Mem, an AI notebook.